**`self_hosted_resources_unsupported_error`**

`self_hosted_resources_unsupported_error` is an error type on a Managed Agents deployment run, in beta on the Claude API. It means that the deployment configures resources, but its environment is self-hosted and cannot mount them. The run's `session_id` is null in this case, and the `error` object has a `message` beside the type.

```json
"error": {
  "type": "self_hosted_resources_unsupported_error",
  "message": "message"
}
```